**Filling in a vendor checklist for the Claude API**

*I've been handed an architecture review form with a row for "multilingual support: status, APIs, models". We use the Claude API rather than a cloud platform. What goes in each box?*

For the Claude API, the row looks like this:

- **Status:** Available.
- **APIs:** two of them, the Messages API and Managed Agents.
- **Models:** all models, on either API.

If the form has a notes field, add that the support is always on in both APIs and that performance varies by language, with the strongest capabilities in widely spoken ones. Don't copy the row unchanged for every other platform. Amazon Bedrock and Microsoft Foundry, for example, list only the Messages API for multilingual support.